**Q: If my eval doesn't pin down which tools the Claude agent calls and in what order, how do I know it didn't just guess?**

Check grounding instead of the route. The grader, meaning the function that scores each output, should confirm two things: the answer is correct, and it is appropriately grounded. That addresses your concern about guessing without dictating the trajectory. A grader that demands one exact tool-call sequence, one phrasing or one intermediate step fails any model that solved the task in a different valid way. If one run searches and then opens a file while another opens the file directly, and both reach a correct, grounded answer, both should pass. The grader should reward the outcome and leave the path open.